The `agent_with_overrides` form is one way to fill the `agent` value when a Claude Managed Agents session is started. Normally the model, system prompt and tools come from the agent object, where the Anthropic Go SDK sets them as `Model`, `System` and `Tools`. This form lets a session replace them, and the replacement is limited to that single session. It does not remove the need for an agent: the session still requires one that already exists.